Each time her translation agent's long conversation gets condensed, Mei's code gathers up the saved glossary notes and pastes them back into a new message. The workaround functions, but it is extra code that she would like to delete.

She can. Her agent uses compaction, which replaces older messages with a summary from Claude, and the Claude API's memory tool, which keeps notes in files outside the conversation. Whenever the memory tool is in the tools list, the API adds text to the system prompt telling Claude to view its memory directory before doing anything else. Compaction replaces only the older messages and leaves the system prompt in place, so that instruction still stands afterward.

Claude can then send a `view` command for the glossary note, and Mei's code returns its text. No resending is needed, although only details that were saved can come back.